**How a message's history affects whether the Safety Cases API can return it**

A message read, the Safety Cases API request that reads a flagged message, can fail with 404 for reasons that concern one message's past. These causes explain why some reads fail while others from the same client succeed.

Three causes apply on Claude Platform, Claude Platform on AWS, and Claude Models on Google Cloud (Anthropic managed) alike. The message may have expired. It may no longer be flagged. Or none of your Safety Cases may list it. Any of these can make the 404 lasting.

The AWS and Google Cloud platforms add causes tied to when the message was sent. One cutoff is the point at which the workspace started using its safety data bucket, and the other is the point at which message reads became available on the platform. A message sent before either point can return a lasting 404. On Claude Platform on AWS, a message that predates the workspace's use of the safety data bucket can also keep returning 503.

A further cause on those two platforms is the absence of a stored copy. This condition has two possible outcomes: the read returns 404, or it returns a response with no content.

Rule out a passing failure before you settle on any of these explanations. Check the request against the limits on message reads, then try again later, because a 404 on only some reads can be temporary. If one message stays unreadable, investigate it another way. If 404s continue on every read, contact your Anthropic account team.